**Is there a way to hook into every HTTP call the Anthropic SDK makes? I'd like to run my own code around each request to Claude without wrapping every call site.**

Yes. The Anthropic SDK has a middleware hook, which also goes by the name interceptor. A middleware is a piece of your own code that gets two chances to act: once before the SDK's HTTP client sends a request, and again after the HTTP client receives the response. You register it when you create the client, so your call sites stay as they are. In Python, with a function of yours named `logging_middleware`, registration is a single constructor argument:

```python
from anthropic import Anthropic

client = Anthropic(middleware=[logging_middleware])
```